Picture a workspace whose organization has a legacy zero data retention (Legacy ZDR) arrangement and no 30-day retention. Its Claude API calls to Claude Fable 5.2 or Claude Mythos 5.2 fail, since Legacy ZDR doesn't extend to these models without express authorization from Anthropic. The ways forward are setting up retention workspace by workspace or talking to the Anthropic account team. The 30-day requirement applies to both models, each of which is designated one of the Covered Models.